Credentials reach a Claude Managed Agents session (beta) by reference, at the moment the session is created, so tokens are not transmitted on every call. The developer lists the IDs of vaults, the stores of per-user credentials. Should two of them hold a matching credential, the first vault with a match wins; in this Python example that is `first_vault` when both match. The list is passed as `vault_ids`.

```python
session = client.beta.sessions.create(
    agent=agent.id,
    environment_id=environment.id,
    vault_ids=[first_vault.id, second_vault.id],
)
```